Literalism, in Claude Opus 4.8, means interpreting a prompt as written and not inferring requests you didn't make. Its upside is precision and less thrash. Three kinds of work generally perform better as a result: API use cases with carefully tuned prompts, structured extraction, and pipelines where you want predictable behavior. Since unstated requests are not inferred, anything you want the model to do belongs in the prompt.